**Worked Example: Naming and Describing a PDF Skill for Claude**

A Claude skill is defined in a SKILL.md file with three core parts: a name that identifies it, a description that says when to activate it, and instructions that say how to execute it. According to Anthropic's November 19, 2025 guide to creating Skills, only the name and description influence triggering, meaning whether Claude calls the skill. This example works through those two parts.

The name should be short, descriptive, lowercase and hyphenated. One of the guide's own examples, `pdf-editor`, suits a PDF skill.

The guide calls the description the most critical component, because it determines when the skill activates. Its weak version reads:

> This skill helps with PDFs and documents.

Its strong version reads:

> Comprehensive PDF manipulation toolkit for extracting text and tables, creating new PDFs, merging/splitting documents, and handling forms. When Claude needs to fill in a PDF form or programmatically process, generate, or analyze PDF documents at scale. Use for document workflows and batch operations. Not for simple PDF viewing or basic conversions.

The second text supplies specific verbs (extract, create, merge), concrete use cases (form filling, batch operations) and a boundary in its final sentence. It follows the guide's advice to write from Claude's perspective and to balance specific capabilities, clear triggers, relevant context and boundaries.

Work on the description continues after release. The guide advises monitoring real-world use and refining the description if triggering is inconsistent. If the outputs vary unexpectedly, the instructions are the part to clarify.